**Q: Desktop-only machine, Claude apps gateway. How can I tell which managed settings source Claude Code picked?**

Call `resolveSettings()` from the Agent SDK on that machine. In the `sources` list it returns, find the `managed` entry and read its `policyOrigin`. The value is `plist`, `hklm`, or `file`, and it names the selected client-side source. That source is the one that must carry the gateway snippet: `forceLoginMethod`, `forceLoginGatewayUrl`, and `parentSettingsBehavior: "merge"`. The check matters because Claude Code reads `parentSettingsBehavior`, the opt-in for merging the settings Claude Desktop passes at launch, only from the selected source.